The internal dashboard that Anneliese built in Java for monitoring Claude Managed Agents has several rough edges. Output appears in big lumps, showing the newest items first means fetching every page and flipping the list, and a timer polls for changes to agents and deployments.

Version 2.47.0 of the Anthropic Java SDK, released on 2026-06-30, added support for five Managed Agents capabilities: event delta streaming, agent overrides, reverse pagination, vault credential injection scoping, and agent and deployment webhook events. Event delta streaming speaks to the lumpy output, reverse pagination to the list flipping, and the webhook events to the polling timer.

Anneliese should upgrade to 2.47.0 or newer. Two related additions came afterward: a session delta accumulator for `agent.message` previews in 2.49.0 (2026-07-16) and threads delta streaming in 2.50.0 (2026-07-22).